The [Deprecated] label appears on many Zoom IQ entries in Zoom's classic OAuth scope list, as reproduced in the Zoom plugin's `classic-scopes.md` file (anthropics/knowledge-work-plugins). Such APIs are listed twice under a scope: once as the current version and once with the label. List conversations, List deals, Upload IQ file and Get a user's playlist all follow this pattern. Under `iq_playlist:read`, for instance, the entries are Get a user's playlist [Deprecated] and Get a user's playlist.